**Two Semgrep projects compared: the MCP tool and organizational memory**

Anthropic's case study of Semgrep, a cybersecurity company and Claude customer, ends with two forward-looking projects. They differ in status, in what they work on and in what they are for.

*Status.* Semgrep had already developed its Model Context Protocol (MCP) tool, which is open source. The organizational memory features were still under development when the case study was written.

*What each works on.* The MCP tool deals with code that an AI assistant, such as Claude, has just generated. Organizational memory draws on people instead. Semgrep Staff Engineer Bence Nagy explained, “We’re building systems that learn from developer comments and decisions to understand non-obvious facts about a codebase.”

*Purpose.* The MCP tool enables the assistant to check its own output for vulnerabilities before delivering it. It grew out of Semgrep's vision of AI that both creates and secures software, with security tools embedded directly in the AI's generation process. The memory features are intended to enhance contextual security: capturing this institutional knowledge is meant to make security assessments more intelligent.

*When the benefit arrives.* A scan through the MCP tool applies to generated code ahead of delivery, while the improvement from organizational memory is described as building over time.

*Common aim.* Semgrep presents both as means to one end. The company aims to ensure that AI accelerates development while maintaining security, so that the entire software industry benefits from both speed and safety.